When a local review of your changes doesn't go deep enough, Claude Code offers a deeper review that runs in the cloud. Signing in with a claude.ai account is one of its requirements. It is closed to organizations that enabled Zero Data Retention, use customer-managed encryption keys, or have the HIPAA configuration applied to Claude Code and Cowork, and it isn't offered on Amazon Bedrock, Google Cloud's Agent Platform, or Microsoft Foundry. This cloud review is called ultrareview, and you reach it by adding the `ultra` argument to the local review command: `/code-review ultra`.